A tea importer's label-copy generator was moved to a new Compute Engine instance by a contractor, and the remaining developer is unsure which Google service account got attached. Claude API sign-in relies on Workload Identity Federation, where the Google identity token must match a federation rule registered with Anthropic.

Decoding the token from inside the workload settles it:

```bash
curl -sS -H "Metadata-Flavor: Google" \
  "http://metadata.google.internal/computeMetadata/v1/instance/service-accounts/default/identity?audience=https://api.anthropic.com&format=full" \
 | jq -rR 'split(".")[1] | gsub("-";"+") | gsub("_";"/") | @base64d | fromjson'
```

Compare three claims in the output. The `iss` value must be `https://accounts.google.com`, `aud` must be `https://api.anthropic.com`, and `email` must equal the address in the rule. When they agree, run the exchange at `POST /v1/oauth/token`. Success yields an `access_token` starting with `sk-ant-oat01-` plus an `expires_in` value in seconds.